**Two bucket failures in a row, or a recovery with no failure**

An unpaired sequence of storage events can happen with Claude API organization webhooks (beta), because a failure or recovery notice for a customer-owned storage bucket may not reach you. Monitoring therefore needs two additions: confirm that objects land in the bucket as you send requests, and run a catch-up for missed events on a regular schedule. A handler should tolerate back-to-back `external_storage.failed` events and an `external_storage.recovered` that has no earlier failure event.